**Credentials that reach several workspaces reach too far**

If the application behind a public-facing agent can authenticate to three Claude workspaces, it can act in all three, including the ones that hold more trusted work. On Claude Managed Agents (beta), the remedy is to place workloads of different trust levels in their own workspaces and confine each workload to one. An API key scoped to that workspace is the fallback method. The preferred method, wherever it is workable, is a Workload Identity Federation rule that is enabled in that workspace alone.